# The life of an Enterprise Admin Console sign-in in Claude Code

Claude Code in the terminal gets an organization's Enterprise Admin Console settings through a sign-in. Each stage of that sign-in exchanges specific data with specific hosts.

**Approval.** The developer approves the sign-in in a browser, and Claude Code then receives a token. The token can read two things: the developer's profile, and the Claude Desktop configuration that applies to that developer, which includes the organization's **Connection** settings. It has no ability to run a model.

**Metrics during the sign-in.** The sign-in itself reports some usage metrics to `api.anthropic.com` and to Datadog at `http-intake.logs.us5.datadoghq.com`. Turning on **Block nonessential telemetry** doesn't stop these metrics. The cause is the order of events: Claude Code downloads that setting only after the sign-in.

**Downloads.** Every time Claude Code fetches settings, it presents the token to `api.anthropic.com` and gets back the settings for that developer. Anthropic records these downloads while usage analytics is on. The developer's Claude account ID, the time, and the Claude Code version are part of each record.

**Completion, renewal, and end.** A second Anthropic host handles these three operations. For each of them, Claude Code sends the sign-in's own tokens to `platform.claude.com`.

**Cleanup.** After an admin removes the organization from the managed settings that were kept beside the console, a sign-in can be left over. The final step of that removal is for developers to run `claude auth logout` in their terminal. It removes the leftover sign-in, and the developer's other Claude Code logins go with it.